**Q: Does Claude keep a library of the charts it draws for me? I assumed they were all saved somewhere as files.**

They aren't saved that way. Claude's custom visuals, the beta diagrams and charts it generates in chat and Cowork on web and desktop, are ephemeral by default. Each one lives inline as part of Claude's response and is not saved automatically or separately when the conversation moves on. Treat a custom visual like a whiteboard sketch rather than a finished file. If one is worth keeping, you have to act on it yourself by choosing Copy as image, Download, or Save as artifact.